The `supplier-quote-request` skill in Anthropic's Claude for Manufacturing plugin gives Claude a specific instruction for single-source parts: "If exactly one approved supplier exists, flag it loudly — that is the finding." The skill adds that this is usually more urgent than the request-for-quote package it appeared in. Once the candidate suppliers are identified in Step 8, the buyer releases the package. Steps 9 to 13 then follow, often across several conversations.